The web fetch tool on Claude Platform, which retrieves webpages and PDFs for Claude, comes in four versions:

- `web_fetch_20250910` provides basic fetch.
- `web_fetch_20260209` provides dynamic filtering only, meaning Claude can run code to filter fetched content before it enters the context window.
- `web_fetch_20260309` provides dynamic filtering and cache bypass.
- `web_fetch_20260318`, the latest, supports dynamic filtering and adds response inclusion control for agentic workflows.

The three earlier versions remain available alongside the latest one.